**Q: When I get a reorder recommendation from the small-business plugin, how am I supposed to know which sales rate it's based on?**

The inventory-planner skill in Anthropic's small-business plugin tells Claude to say which rate went into each number. Two rates are in play: the higher of the 7-day and 28-day daily sales rates drives the stockout date, and the 28-day rate drives the order quantity. An owner who can see "running out on the 5.8 rate, ordered on the 4.1 rate" can override either one in seconds.

The skill also tells Claude never to cover both rates with a single term such as "planning velocity". Its reason is that the two numbers differ on exactly the items that matter most.